A freelance JavaScript developer named Lin works across many local folders. She wants commands that Claude Code runs to read and write freely on her disk, while network access stays isolated and GitHub and npm are allowed in advance.

Claude Code's sandbox handles this with `sandbox.filesystem.disabled`, which skips filesystem isolation and keeps network isolation, combined with `network.allowedDomains` to pre-allow the two services. The key has user or managed scope, so Lin adds this to `~/.claude/settings.json`:

```json
{
  "sandbox": {
    "enabled": true,
    "filesystem": {
      "disabled": true
    },
    "network": {
      "allowedDomains": ["github.com", "*.npmjs.org"]
    }
  }
}
```

This configuration is for trusted workloads only. Sandboxed commands can now write wherever Lin can, including shell startup files, executables on `$PATH`, and `~/.claude/settings.json`, and they could use that to widen their own access.